With a Claude Enterprise MCP tunnel spread over three hosts, a fresh log line on one host leaves the other two unchecked. The member who tests the tunnel repeats the tool call through the connector in claude.ai while you read the proxy log on all three. You're finished once every host has a new `request completed` line from `mcp-proxy`. The rule is the same for several clusters, and it is set aside only if your procedure names which install to test.